Front-desk software for a small hotel group is written in C#, and managers want a button that drafts a welcome letter for arriving guests. The developer would like to call Claude with typed objects instead of assembling JSON strings.

The Anthropic C# SDK is the client library for the Claude API, distributed on NuGet under the name `Anthropic`:

```bash
dotnet add package Anthropic
```

Two namespaces are needed, and the request goes through `client.Messages.Create`:

```csharp
using Anthropic;
using Anthropic.Models.Messages;

var client = new AnthropicClient();
var message = await client.Messages.Create(new()
{
    Model = Model.ClaudeOpus5_6,
    MaxTokens = 1024,
    Messages = [new UserMessageParam { Content = "Draft a welcome letter for a weekend stay." }]
});
Console.WriteLine(message);
```

`AnthropicClient` is the client class, `Model.ClaudeOpus5_6` selects Claude Opus 5.6, and `UserMessageParam` carries the user's text in `Content`. The call is awaited, and the last line prints the returned message.